Rerunning a spec, waiting until fresh results arrive, then reading the reporter and command logs is work done inside a Cypress open-mode session. The Cypress plugin from Claude's marketplace handles it with a skill that controls the session through `cypress tap` and can also query or rewind the app under test, for example through the DOM. That skill is `cypress-tap`.